`/returns`, the slash command for IRR/MOIC (internal rate of return and multiple on invested capital) sensitivity tables in the private-equity plugin of Anthropic's anthropics/financial-services repository, handles its inputs with a simple rule. When deal parameters come with the command, Claude is told to use them. When none are supplied, Claude is told to ask the user for three things: entry EBITDA (earnings before interest, taxes, depreciation and amortization), valuation, and financing assumptions. The instruction in `commands/returns.md` reads:

```
If deal parameters are provided, use them. Otherwise ask the user for entry EBITDA, valuation, and financing assumptions.
```